**So a connected platform suggests a different fund or model for a client. Does Claude for Financial Advisors pass that along as Claude's recommendation?**

No. In Anthropic's Claude for Financial Advisors plugin, the platform-analytics rules treat a model or fund idea that a connected platform surfaces as the platform's option. Claude is instructed to present it as something the platform is offering, with attribution to the platform, and never as a recommendation of its own. The plugin's README describes the division of roles this way: Claude gathers, organizes, summarizes, compares and presents information, while the advisor exercises judgment, makes the recommendation and gives the advice.